One part of a brand's communication stays the same across every channel, every audience and every content type: its personality, values and identity, taken together as the brand's character. Tribe AI's Brand Voice plugin for Claude Cowork calls this fixed part voice. Its brand-voice-enforcement skill defines voice as WHO the brand is and holds it constant while tone is allowed to vary.